# Worked Example: A Zoom Contact Center Native Service Goes Quiet After a Release

Suppose a developer ships a release of an app that uses a Zoom Contact Center native service, and afterward the service no longer responds. Two entries in "Common Drift and Breaks", the Contact Center troubleshooting guide of the partner-built Zoom plugin for Claude in anthropics/knowledge-work-plugins, match this situation.

**Entry one: "Native Service Not Responding".** The guide's likely causes are SDK initialization that ran too late, the wrong channel item (a mismatch between `entryId` and `apiKey`), and listeners or delegates attached once the service had already started. The developer follows the three checks in sequence. Initialization is moved to an earlier point in the app lifecycle. The pairing of item and channel is validated. Listener registration is placed before the call to `fetchUI`.

**Entry two: "Behavior Changed After Release".** Because the trouble followed a release, this entry is relevant too. It lists three likely causes: the date for minimum version enforcement has arrived, a deprecated callback has been removed or altered, or the SDK has brought new defaults in channel behavior. The developer starts by confirming the SDK version that production is actually running. Next comes a review of the changelog and deprecation notes, which is where a removed or changed callback would be looked for. The last step is adding adapter guards around optional fields and methods.

Between the two entries, the developer has six candidate causes and six checks. The guide presents the causes as likely ones, so any of them could account for the silent service in this example.